A CRM importer turns sales emails into contact records with Claude Fable 5.2. Names and addresses arrive intact, yet remarks that are plainly in the email sometimes go missing. The schema looks like this:

```json
{
  "type": "object",
  "properties": {
    "notes": { "type": "string" },
    "name": { "type": "string" },
    "email": { "type": "string" },
    "age": { "type": "integer" }
  },
  "required": ["name", "email"],
  "additionalProperties": false
}
```

The importer uses structured outputs, which constrain Claude's output to a JSON schema, and property order explains the loss. Claude Mythos Preview and models numbered 5.5 or lower write properties in the order the schema lists them, required or optional. They can skip an optional property and can't go back to it after writing a later one.

Here the optional `notes` comes first. Once Claude Fable 5.2 starts with `name`, the output can't include `notes`, and the request still succeeds. Listing `notes` after `name` and `email` is one remedy.